# Troubleshooting: Compaction Fires Too Early or Adds No Value

**Applies to:** SDK-based context compaction in the Anthropic Python SDK (0.74.1 or later), enabled with `compaction_control`, which swaps the conversation history for a summary when token usage crosses a threshold. The guidance dates from the Claude Cookbook tutorial of November 24, 2025. Opus 4.6 users are advised to use server-side compaction, which needs no SDK-level configuration.

## Symptom: compaction triggers although the conversation is still small

Check whether the agent uses server-side web search tools or server-side Extended Thinking. These involve server-side sampling loops, and as of November 24, 2025 compaction did not work optimally with them. Cache tokens pile up across the loops, so the threshold can be crossed because of cached content rather than actual conversation history. The recommendation was to avoid compaction for such workflows and wait for the limitation to be addressed. Client-side tools and standard tool use are the setups where the feature works best.

## Symptom: compaction runs but the task never needed it

Measure how many tokens the whole task consumes. When it completes within 50k-100k tokens, it counts as a short task, and compaction brings only unnecessary overhead. Run that workflow without compaction.

## Symptom: results are weaker after a summary

Summaries compress or omit some details. Record when each compaction happens and compare the agent's output before and after to verify that quality is maintained. Then adjust the threshold to what this workflow needs. A task that requires extensive historical context should use a higher threshold.